**Q: I'm new to the Employment Counsel plugin in Anthropic's claude-for-legal repository. Am I right that `investigation-add` is the command for starting a brand-new investigation?**

No, that is not its purpose. The `investigation-add` skill in the employment-legal plugin is written for an investigation that is already open. Its description says: "Use when new evidence, interview notes, or document productions come in for an open investigation."

So the trigger is fresh material arriving on an existing matter. If you have just finished an interview and have notes, or a production of documents has landed, or some other new evidence has turned up, you run `/employment-legal:investigation-add` with the matter name and give it that material. The skill then adds the data to the open investigation log.